Ming Vasquez uses a browser extension with her coding assistant and wondered whether published hijacking test results described her own setup. They describe something narrower. In the prompt injection evaluation Anthropic commissioned from Trajectory Labs, Codex and Claude Code used an identical browser integration produced by Trajectory Labs, PBC. It supplies a set of MCP tools that are a thin wrapper around common Chrome APIs such as `navigate`. Safeguards built into first-party integrations, such as the Chrome extensions from OpenAI and Anthropic, were not tested. For that reason Anthropic says the results should be viewed as a measurement of the underlying model, not of the complete set of safeguards that might exist in a given deployment.